**`sandbox_path` skill entries**

`sandbox_path` is a type of `skills` entry for a Claude Managed Agents agent created on Amazon Bedrock through the beta `POST /anthropic/v1/agents` endpoint. It points to a folder in the session's sandbox that contains skills. Its `path` is absolute, has up to 1024 printable ASCII characters, and contains no ".." segment and no template variable. `/mnt/memory` and everything under it are not allowed, because sessions write there. The session's agent needs the `read` tool enabled.

```json
{"type": "sandbox_path", "path": "/opt/skills"}
```